# Worked example: an internal billing API in Claude Tag

An admin wants Claude Tag to call a billing service at `api.example.com`. The service isn't in the **Add a connector** list, but it has an HTTP API, and any such service can be added as a custom connector.

The general entry point is **Organization settings > Claude Tag** (`claude.ai/admin-settings/claude-tag`), then **Claude's access**, the **Claude's connectors** tab, **Add**, and **Custom connector** at the bottom of the list. This admin, however, wants the credential narrowed before any channel can use it, so she works through a new bundle, whose contents apply only in the places the bundle applies.

**Choosing the type.** The billing API reads its key from this header:

```
Authorization: Bearer <token>
```

That is the **Bearer** type, which fits most SaaS REST APIs. Had the API wanted `Authorization: Basic <base64(user:password)>`, she would pick **Basic**, and a token in the request body or query string would call for **Body parameter**.

**Filling the form.**

| Field | Value |
| :- | :- |
| Name | Internal billing API |
| Credential type | Bearer |
| Allowed websites | `api.example.com` |

Only the listed host will ever receive the credential. A wildcard would be allowed as the leftmost label, but she couldn't enter a lone `*`, since every credential is limited to specific hosts.

**Sequencing the rollout.**

1. She adds the connector to the new bundle: **Add** under **What's in it**, then **Connector**, then **Custom connector**.
2. She selects **Edit** from the menu on the connector's row under **What's in it** and narrows the credential.
3. She adds the bundle's places last.